The review-reputation skill in Anthropic's Small Business plugin sets the ordering rhythm per customer, not per business. Under its churn-signals.md reference, a customer counts as quiet when the gap since the last order has stretched well past that customer's own normal interval. The skill avoids a single company-wide average because that comparison yields a list full of annual customers who are perfectly happy. In its example table, Kirby St. LLC has a 12-month normal interval and a 13-month current gap, and is read as "Normal — leave alone."